**I poke at the Claude API from my terminal with `ant`. Do I have to switch over to a Python script to see a streamed response?**

You can stay in the terminal. The `ant` CLI's `ant messages create` command accepts a `--stream` flag, which makes the Messages API response stream. This command sends "Hello" to Claude Opus 5.6:

```bash
ant messages create --stream \
  --model claude-opus-5-6 \
  --max-tokens 1024 \
  --message '{role: user, content: "Hello"}'
```

The remaining flags are the same ones that a non-streaming call uses: `--model` takes the model ID, `--max-tokens` sets the output limit (1024 here), and `--message` supplies the user message. Adding `--stream` is what turns on incremental delivery.